### Relative paths in the Claude button samples

*I spotted what looks like a typo. Both example buttons use paths with no host. Shouldn't they point at an Anthropic domain?*

It isn't a typo. In the Claude Platform OAuth samples, neither button links straight to Anthropic. Each `href` is a route on your own back end:

```html
<a class="claude-button" href="/auth/claude">
<a class="claude-button" href="/claude/billing/link">
```

These are only the opening tags. The first belongs to the Claude sign-in button, and `/auth/claude` is the back-end route that starts the sign-in. The second belongs to the Linked billing button ("Link your Claude organization"), and `/claude/billing/link` is the back-end route that starts the approval. A click therefore reaches your server first. Claude Platform OAuth is a Beta Service: endpoints, parameters and behavior can change during the beta, and it might not be suitable for production use.